Does the choice of cloud affect access to SDK retries for refused Claude requests? Both Google Cloud variants of Claude Models (Google managed and Anthropic managed) support them, as do Microsoft Foundry, Claude Platform on AWS, Amazon Bedrock and Amazon Bedrock (bedrock-runtime), along with the Claude API. The feature behind these retries is client-side fallback, and on each of those platforms it carries beta status.